**sec-default and registered tools missing from the pool**

Claude Code's built-in sec-default mod hooks `tool.call`, `tool.run` and `prompt.submit`. If its `tool.list` rule left a plugin-registered tool out of the engine's newest raise of that event, a call of the tool is refused, whoever makes it. Two reasons are given: a loop can hold an older tool pool, and the plugin's own `tool.call` hook answers ahead of the permission check. The model's other calls pass. sec-default remembers each of them until it is allowed or until the person's next prompt.